The same feature can be disabled for one model and encrypted with the customer's key for another inside a single Claude Platform organization. Under customer-managed encryption keys (CMEK), it is off with Claude Mythos or Claude Fable models. With the remaining models, its at-rest data falls under the customer's key. That feature is structured outputs, which includes marking tools with `strict: true`.